When a macOS app built on the Zoom Meeting SDK hits a 401 or a signature error, there are three places to look: the claims in the signature that the backend generates, time skew, and app credentials (the Client ID and Secret) that do not match. This diagnosis is the first entry of the "Fast Decision Tree" in the Meeting SDK macOS 5-Minute Preflight Runbook, a checklist in the Zoom plugin for Claude.